**Nothing stored after the response, yet "No" for HIPAA**

Returning results in the response without keeping them earns three Claude Messages API features eligibility for zero data retention, under Legacy ZDR and Enterprise Frontier Safeguards ZDR (beta). HIPAA readiness excludes all three, so protected health information must not be sent through them, and you shouldn't rely on the API to block them. Advisor model output comes from the advisor tool (`advisor`). Per-call, in-memory searches of tool definitions come from the tool search tool (`tool_search`). Statelessly round-tripped compaction results come from threshold compaction (`context_management`).